**A run reached its budget** is one reason that a Claude Approvals classifier gives no answer. Claude Approvals is a check on GitHub pull requests that reports who still has to approve, and the reason shows under **Classifier results** in Claude's comment on the pull request. Two fixes apply. Split the pull request, or raise `time` or `cost`. Raising is an option only for a value that is still under its maximum.